Age decides when encrypted prompts, responses, and model reasoning are cleared from a customer's Google Cloud Storage bucket. An object is deleted after it has become 28 days old, and no less than a day passes before it's removed permanently. This content is called Sealed Safety Data, one of the categories that Anthropic's Enterprise Frontier Safeguards (EFS, beta) writes to customer-owned storage. The mechanism that carries out both steps is the set of lifecycle rules on the bucket.